**The quick-reference sheet in the Claude Code champion kit**

The quick-reference sheet is an appendix of the Claude Code champion kit, a guide for engineers who help their teams adopt Claude Code. It is meant to be pinned in a channel or shared on its own. The sheet covers the seven techniques that most reliably move someone from a first trial to daily use: providing context with `@file` or `@directory/` references, plan mode (**Shift+Tab**), `/init` and `CLAUDE.md`, skills saved as `SKILL.md`, Stop hooks for completion notifications, pasting failures back to Claude, and stating the scope of an edit.